**Why a pinned older Opus became Opus 4.6**

Some Claude Code users who had pinned an older Opus model found themselves on Opus 4.6 without changing anything. The move was automatic, and it applied to anyone with Opus 4 or Opus 4.1 pinned, because both models were taken out of Claude Code on the first-party API. The release that made this change was Claude Code 2.1.68.